**Diagnosing a failed rejoin or resume in Zoom Contact Center**

When rejoining or resuming fails in a Zoom Contact Center integration, two areas need checking for a mismatch: the lifecycle callbacks and the deep-link/scheme configuration. That pairing of symptom and cause is the third branch of the Fast Decision Tree in the Zoom plugin's Contact Center Web preflight runbook (`skills/contact-center/web/RUNBOOK.md`), a checklist in Anthropic's knowledge-work-plugins GitHub repository meant for use before deep debugging.